**Sign in with your organization** is the Claude Desktop option that signs a user in to Claude for Government. Choosing it makes the app ask the Claude for Government host to start a sign-in, display the pairing code it receives, and open the host's sign-in page in the default browser. The page requests the user's agency email address, then passes the browser to the sign-in service and from there to the agency's identity provider. Once signed in, the user acknowledges the system-use notification, checks that the browser's code matches the app's, and approves.